`npx tsx weather.ts`, `uv run weather.py` and `python weather.py` each run a single-file Claude Agent SDK script from the terminal. The file combines three things: a custom tool definition, the in-process MCP server that wraps it, and the `query` call that uses it. The first command is for TypeScript and the second for Python with uv. The third is for Python with pip, and the virtual environment where the SDK is installed must be activated first.

```bash
# TypeScript
npx tsx weather.ts

# Python (uv)
uv run weather.py

# Python (pip), with the virtual environment active
python weather.py
```